For requested conversation summaries on Microsoft Foundry (hosted on Azure), the Opus list holds three versions: 4.8, 5 and 5.5. A team upgrading its Opus model should notice which version is absent, since the newer one has the on-demand compaction beta (Messages API, header `compact-2026-09-04`) on both Google Cloud offerings, Anthropic managed and Google managed, and on Microsoft Foundry (hosted on Anthropic), yet not on the Azure-hosted list. That model is Claude Opus 5.6.